A construction-estimating startup has Claude, running as `claude-opus-5-5`, fetch tender packs from municipal bid portals. To save clicks, the developer added a step that unzips each pack with a shell tool and pastes the contents back into the chat.

That step should come out. The agent uses the browser toolset, a beta class in the Claude Platform Python and TypeScript SDKs that passes Claude's browser use tool calls to the developer's own driver. A file downloaded through the toolset shouldn't be read into the conversation, and shouldn't be run, until a person decides to do so. Here an estimator makes that call for each pack.

The folder's location matters as well. Keep the download directory where Claude's other tools can't reach it, which includes the shell tool and any file tool the agent offers.